"Written by" labels appear under every draft in a newsroom's writing tool, and the engineer who built it fills them in with the model name that his code sent to the Claude API. The tool streams its drafts and uses server-side fallback, where the server moves a refused request to another model. An editor asks whether those labels can always be trusted.

They can't, as built. With server-side fallback on the Claude API, another model can take over partway through a streamed response, so the model that answered may differ from the one first requested. Copying the requested name into the label would then credit the wrong model.

The engineer should stop assuming and have the streaming code find the model that answered. The same code can mark where the takeover happened while still showing text as it arrives.